Nearly all turns from a robotics company's Claude Fable 5.2 refactoring agent are short, so a reply limit near 16,000 tokens seemed generous. Most jobs still end early.

A rare long turn is enough, because one response that hits `max_tokens` ends the whole attempt. On Anthropic's internal repository-task benchmark, only 1.7% of Claude Fable 5.2's turns passed 16,384 tokens under a higher cap, yet that cap ended most attempts. Results at default effort on the Messages API, at list prices:

| `max_tokens` | Attempts ended by the cap | Tasks solved | Cost per solved task |
| --- | --- | --- | --- |
| 16,384 | 85% | 20.3% | $27.96 USD |
| 64,000 | 2% | 77.4% | $24.42 USD |
| 128,000 | 0% | 78.2% | $24.52 USD |

The first row averages two runs and the others are single runs. Moving the agent to 64,000 or 128,000 gives those long turns room.